# One chance or many: which claude.ai steps for an MCP tunnel need care the first time

When an Owner sets up an MCP tunnel in Claude Enterprise, some values can be collected from the page and others get a single chance. The table follows the order of the steps, which begin once the organization has access to MCP tunnels.

| Step | What to watch |
| --- | --- |
| **Create tunnel** under **Organization settings > Tunnels** | The name is fixed once entered |
| **Create connect token**, with a name and a lifetime | Shown a single time; write down when it expires |
| Copy the **Tunnel ID** and **Domain** | The ID starts with `tnl_`; the domain resembles `abc123.tunnel.anthropic.com` |
| **Create setup token** | Shown a single time; skipped if the engineer uses their own certificates |
| Hand over | Tokens travel through the organization's secrets manager |

Both tokens carry real power. With a connect token, any tunnel client can receive any request meant for the tunnel. With a setup token, the holder can add or revoke a certificate authority (CA). Its intended use is for the stack's setup component to add the CA behind the server certificate of the proxy, `mcp-proxy`, through the tunnel certificate API, which is in beta. It expires after 1 day unless 7 days is selected under **Expires in**.

Two situations change the first row. For an additional install of a tunnel that exists, the Owner opens that tunnel's page instead of creating one, and names the new connect token for the install. And if an existing tunnel's page carries a **Beta** badge or **Beta token**, or the **Connect tokens** section is missing, it is a research preview tunnel, and the guidance on upgrading from research preview comes first.